**Worked example: checking a request against the Microsoft 365 plugin for Claude**

Suppose an analyst on Claude's Team plan wants to prepare for a project review using material kept in Microsoft 365. She has a company address and a personal outlook.com address, and she wants to know whether the Microsoft 365 plugin suits the job.

**Account.** Team and Enterprise plans support work or school accounts only, so she connects her company address, which has the form you@yourcompany.com. Her outlook.com address would be an option only on Free, Pro, Max, or Ultra, the plans that accept personal accounts (outlook.com, hotmail.com, or live.com) as well as work or school accounts.

**Tasks.** She wants to find the project's documents, reread the email discussion, and see what meetings and chats show. Each item matches a stated capability of the plugin: searching and analyzing documents across sites and libraries, reviewing email threads and communications, and extracting insights from calendar and chat data.

**Tools.** The plugin provides seven tools. Two carry SharePoint in their names (`sharepoint_search` and `sharepoint_folder_search`), two carry Outlook (`outlook_email_search` and `outlook_calendar_search`), and the other three are `find_meeting_availability`, `chat_message_search`, and `read_resource`.

**Access.** According to the plugin's marketplace listing, it respects all existing permissions and security controls as it makes Microsoft 365 a native part of Claude workflows.

Her result is that the company account is the one to connect, and her three tasks all fall within what the Microsoft 365 plugin is described as doing.